# How to run a resumable upload to Google Drive

The Google Drive API v3 accepts content at `https://www.googleapis.com/upload/drive/v3/files` in three `uploadType` modes. The `media` mode (content only) and the `multipart` mode (metadata plus content) are limited to 5 MB. Use `resumable` when a file is over 5 MB or when network reliability matters.

1. Send `POST ?uploadType=resumable` with the metadata JSON and the headers `X-Upload-Content-Type` and `X-Upload-Content-Length`. The `Location` header of the response is the session URI.
2. `PUT` the content to the session URI, either all at once or in chunks that are multiples of 256 KiB, each with `Content-Range`.
3. If the transfer is interrupted, `PUT` with `Content-Range: bytes */<total>` to query progress, then resume.

The google-drive-api skill in Anthropic's claude-tag-plugins repository shows the first two steps in this script:

```bash
# file size: wc -c is portable across GNU and BSD/macOS (stat -c %s is GNU-only)
SIZE=$(wc -c < demo.mp4 | tr -d ' ')

RESP=$(gdrive -X POST -i \
  "https://www.googleapis.com/upload/drive/v3/files?uploadType=resumable&fields=id" \
  -H "Content-Type: application/json; charset=UTF-8" \
  -H "X-Upload-Content-Type: video/mp4" \
  -H "X-Upload-Content-Length: ${SIZE}" \
  -d '{"name":"demo.mp4","parents":["FOLDER_ID"]}')
SESSION_URI=$(printf '%s' "$RESP" | grep -i '^location:' | tr -d '\r' | awk '{print $2}')

# guard: no Location header means the session was not created — print the error and stop
if [ -z "$SESSION_URI" ]; then printf '%s\n' "$RESP" >&2; else
  curl -sS -X PUT "${SESSION_URI}" -H "Content-Type: video/mp4" --data-binary "@demo.mp4"
fi
```

The size comes from `wc -c`, which works on GNU and BSD/macOS alike; `stat -c %s` would work only on GNU. The script then pulls the session URI out of the `Location` header. An empty result means no session exists, so the response is printed as an error and the `PUT` is skipped.